On a freshly provisioned host at a print shop, a developer is assembling the Python process that will answer an agent's job-queue lookups by calling an internal Model Context Protocol (MCP) server. The tools are already declared on the agent as custom tools.

In Claude Managed Agents (beta), this process is the self-hosted sandbox worker. It authenticates with the environment key, so the Claude API key stays off the host. Given an open `mcp_session`:

```python
from anthropic.lib.environments import EnvironmentWorker
from anthropic.lib.tools.agent_toolset import beta_agent_toolset_20260401
from anthropic.lib.tools.mcp import async_mcp_tool

environment_key = os.environ["ANTHROPIC_ENVIRONMENT_KEY"]
environment_id = os.environ["ANTHROPIC_ENVIRONMENT_ID"]
client = AsyncAnthropic(auth_token=environment_key)

await mcp_session.initialize()
listed = await mcp_session.list_tools()
mcp_tools = [async_mcp_tool(tool, mcp_session) for tool in listed.tools]
await EnvironmentWorker(
    client,
    environment_id=environment_id,
    environment_key=environment_key,
    workdir="/workspace",
    tools=lambda env: [*beta_agent_toolset_20260401(env), *mcp_tools],
).run()
```

A new machine needs three things prepared: the variables `ANTHROPIC_ENVIRONMENT_KEY` and `ANTHROPIC_ENVIRONMENT_ID`, and the `/workspace` directory, which has to exist before the worker is started.